**Q: I added my remote MCP server to `mcp_servers` in a Messages API call. Where do I say which of its tools Claude gets?**

That goes in an MCP toolset, an entry in the request's `tools` array. The MCP connector, a beta feature that links the Messages API to remote Model Context Protocol servers, splits the work in two. `mcp_servers` holds the connection details, and the toolset controls which tools are enabled and how they are configured. A toolset has two required fields: `type` must be `mcp_toolset`, and `mcp_server_name` must match a server's `name`. In Python:

```python
client = anthropic.Anthropic()

response = client.beta.messages.create(
    model="claude-opus-5-6",
    max_tokens=1000,
    messages=[{"role": "user", "content": "What tools do you have available?"}],
    mcp_servers=[
        {
            "type": "url",
            "url": "https://example-server.modelcontextprotocol.io/sse",
            "name": "example-mcp",
        }
    ],
    tools=[{"type": "mcp_toolset", "mcp_server_name": "example-mcp"}],
    betas=["mcp-client-2025-11-20"],
)
```